**The Vertex AI row says `inference_geo` isn't supported. Does that "No" cover every way of running Claude on Google Cloud?**

It covers one of two. Anthropic's docs name two separate Google Cloud offerings. "Claude Models on Google Cloud (Google managed)" is their name for Claude on Vertex AI, and any availability status shown for Vertex AI describes that offering. That includes the "not supported" entry for `inference_geo`, the data residency parameter. "Claude Models on Google Cloud (Anthropic managed)" is the other offering, and its feature availability is documented separately. A Vertex AI status, whether yes or no, therefore tells you nothing certain about the Anthropic managed offering. Find out which of the two your project uses, then read the availability information written for that one.